Seconds measured against the Claude API depend partly on traffic load, time of day and the network. A developer timing several effort levels (the setting that governs a Claude model's token spending) should therefore alternate among them during the test, and should not run them as consecutive blocks. This interleaving applies whenever latency is what is being compared, and the runs themselves should come from the workload's eval. The whole procedure is known as an effort sweep.